Contributors to an open-source board-game rules helper keep forgetting a convention: every Claude reply is supposed to be checked for correct types as soon as it comes back. The maintainer catches the omissions by eye in pull requests and wants the rule enforced in one place.

The Anthropic Java SDK can make response validation the default for all method calls. Response validation is the upfront check that a response is completely well-typed. Without it, the SDK stays silent about a mismatched type and throws `AnthropicInvalidDataException` only if the property is accessed directly. The maintainer turns it on with `responseValidation(true)` while building the client:

```java
import com.anthropic.client.AnthropicClient;
import com.anthropic.client.okhttp.AnthropicOkHttpClient;

AnthropicClient client = AnthropicOkHttpClient.builder()
    .fromEnv()
    .responseValidation(true)
    .build();
```

Calls made through this client are validated by default, so contributors no longer need to chain `validate()` after each `client.messages().create(...)`.